# How to pause a Managed Agents deployment with curl

Pausing a deployment in Claude Managed Agents (beta) takes one call to the Claude API's Pause Deployment endpoint. These steps cover the Claude API at `api.anthropic.com`.

1. **Find the identifier.** The route is `POST /v1/deployments/{deployment_id}/pause`. Its only path parameter, `deployment_id`, is a string that uniquely identifies the deployment you want to pause, for example `depl_011CZkZcDH3vPqd7xnEfwTai`. Store it in the shell variable `DEPLOYMENT_ID`, and keep your API key in `ANTHROPIC_API_KEY`.

2. **Choose the headers.** The endpoint accepts three optional headers: `anthropic-version`, a string; `anthropic-beta`, an array of beta names; and `anthropic-workspace-id`, a string. The command below sets the version to `2026-10-21` and names the beta `managed-agents-2026-04-01`.

3. **Send the request without a body.** Use `-X POST` to set the method, add `Content-Length: 0` for the empty payload, and pass the API key as a bearer token:

```bash
curl https://api.anthropic.com/v1/deployments/$DEPLOYMENT_ID/pause \
    -X POST \
    -H 'Content-Length: 0' \
    -H 'anthropic-version: 2026-10-21' \
    -H 'anthropic-beta: managed-agents-2026-04-01' \
    -H "Authorization: Bearer $ANTHROPIC_API_KEY"
```

4. **Read the reply.** A 200 response carries a `BetaManagedAgentsDeployment` object, which is the deployment itself in JSON form. Compare its `id` and `name` with the deployment you meant to pause.

Claude Platform on AWS and Google Cloud (Anthropic managed) offer the same operation, but each uses its own host and its own authentication, so this exact command applies only to `api.anthropic.com`.